**The Alt key and Claude Desktop's application menu on GNOME**

Pressing Alt on its own stopped opening the application menu on GNOME as of Claude Desktop v4.4212.0 (2026-10-29), which removed that shortcut. The reason given was keyboard layout switching: with the shortcut gone, changing layouts with Alt+Shift no longer opens the menu. F10 was left in place and still opens the application menu.